**Q: Sentry API: events over time for a chart, or just a total. Which endpoints?**

Two endpoints sit next to Sentry's Discover query (the cross-project event search at `GET /api/0/organizations/{org}/events/`), as listed in the sentry-api skill's reference in Anthropic's claude-tag-plugins repository:

```
GET /api/0/organizations/{org}/events-stats/
GET /api/0/organizations/{org}/events-meta/
```

`events-stats/` returns time-series data. It takes the same parameters as Discover, such as `query`, `project`, `environment`, `dataset` and `statsPeriod` or `start`/`end`, and adds two more: `interval` and `yAxis`, an aggregate that can be repeated. `events-meta/` counts the matching events and returns a response of the form `{"count": N}`, which suits the case where a single number is all you need.